An engineer adding a chat helper to a project management product generated one callable function for every endpoint in the company's internal API and handed all of them to Claude. In trials, a request to move a task's due date sometimes triggers a call meant for calendars or milestones.

The size of the set is worth examining first. In Claude API tool use, each of those functions is a tool, defined by a name, a description and an `input_schema`. Too many tools can confuse the model, so the tool count should be limited and the set kept focused.

Applied to this helper, the engineer lists what users actually ask it to do, such as finding tasks, updating due dates and assigning owners. The request then includes definitions for only those jobs and leaves out endpoints for billing or administration that the helper has no reason to call.